Farah leads developer tooling at an online retailer. Engineers send her each Claude Code add-on they want, she runs a command on it by hand, reads what it uses, and replies yes or no. She would like that decision made automatically at load time.

A policy mod does this. A mod is a plugin that runs code inside Claude Code, and each time another mod is about to load, hers receives an event named `plugin.register` carrying the list that `claude plugin validate` prints. A mod listed in the `prependPlugins` managed setting can read that list and refuse the loading mod.

```javascript
export function register(on) {
  on('plugin.register', async ($, e, next) => {
    // inspect e.uses.calls here
    return next(e)
  })
}
```

Returning `next(e)` lets the mod load. If the hook throws or exceeds its time limit, Claude Code skips the hook and the mod being checked loads.